One technology customer saw campaign execution run 90% faster on a marketing platform using Claude Opus 4.7. A broader figure reported for the same platform is 90%+ faster time-to-live for campaigns. The stated cause is first-pass accuracy: when it is higher, content clears governance checks sooner. These numbers appear in Anthropic's case study of Gradial, the startup that operates the platform.